Zoom for Claude is a connector listed in the Claude marketplace on claude.com, at the address claude.com/marketplace/plugins/zoom-for-claude. Its tagline reads "Search, recap, and act on your Zoom meetings." Once added to Claude, the connector lets a user look for past Zoom meetings, get recaps of them, and take action on them from within Claude. The marketplace page offers an "Add to Claude" button for it.